Four environment variables appear in the configuration table for an app that runs inside the Zoom client during meetings, such as a poll, game or collaboration tool. They hold a client ID, a client secret, a redirect URI and a session secret. The partner-built Zoom plugin's in-meeting apps guide (anthropics/knowledge-work-plugins on GitHub) gives their exact names:

```
ZOOM_APP_CLIENT_ID
ZOOM_APP_CLIENT_SECRET
ZOOM_APP_REDIRECT_URI
SESSION_SECRET
```